Film production software has to cope with two kinds of input. The studio's technical lead supplies an exact specification for a call sheet generator. Producers, by contrast, send tangled notes mixing a rain delay, a sick actor, and a lost location, with no stated request. The developer assumes that each kind needs a different model.

Claude Fable 5 improves on Claude Opus 4.8 at both. On complex, well-specified problems such as the generator, it has better first-shot correctness, meaning that the first attempt is more often right. It is also better at navigating ambiguity, performing well when given a complex, multithreaded request and asked to determine the next steps.

The developer can therefore send the specification in full for the first case, and for the second, pass along the producer's notes and ask Claude Fable 5 to work out what should happen next.